**Three settings for a US regional Claude call from Rust on Bedrock**

Reaching Claude Opus 4.6 through the US regional endpoint of Amazon Bedrock (`bedrock-runtime`) from Rust depends on a region (`us-west-2`), a `us.` model ID, and an `anthropic-version` header of `bedrock-2023-05-31`. That header is mandatory for any model numbered 4.6 or lower. The region and header are both set on `anthropic::platforms::bedrock::ClientBuilder`:

```rust
use anthropic::{
    platforms::bedrock,
    types::messages::{MessageCreateParams, MessageParam},
};

#[tokio::main]
async fn main() -> anthropic::Result<()> {
    let client = bedrock::ClientBuilder::from_env()
        .region("us-west-2")
        .default_header("anthropic-version", "bedrock-2023-05-31")
        .build()?;

    let model = "us.anthropic.claude-opus-4-6-v1";
    let question = MessageParam::user("Summarize ownership in Rust.");
    let params = MessageCreateParams::builder()
        .model(model)
        .max_tokens(256)
        .messages([question])
        .build();
    let message = client.messages().create(params).await?;
    Ok(())
}
```

Global routing takes the same client with `global.anthropic.claude-opus-4-6-v1`.